**Q: A coworker told me the Colibird plugin will just answer my messages for me automatically once it's set up. I'm pretty new to Claude Code, so is that how it works?**

That isn't what Colibird's marketplace listing describes. According to the listing, the plugin's skills help Claude Code draft replies for you to send. Claude Code prepares the text, and sending it is your step.

The drafting sits alongside the plugin's other job, which is helping Claude Code read your Mail, Calendar, Teams, OneDrive, files and Office documents on a Mac or Windows PC. The skills work through LMCP, Colibird's connector, and the plugin requires the LMCP app, so you need that app in order to use the reply-drafting skills.